# Worked Example: Checking a Launch Plan with Claude Tag

Launch is close, and someone in the project's Slack channel asks whether the plan covers the EU rollout. Priya wants the answer without re-reading the whole plan. The channel has a "Knowledge and docs" connection to Google Drive, where the plan is stored, and that connection is what allows Claude Tag to search it.

**Where she asks.** Priya writes to `@Claude` in this same channel, because it is where the question came up.

**What she writes.** Her first draft is only the question of whether the plan covers the EU rollout, which could be answered with a yes or a no. She adds a second sentence and posts:

```text
@Claude does the launch plan cover the EU rollout? Quote the relevant section if it's there.
```

The message points Claude Tag at a named document, the launch plan, and at a specific question about it. The request for a quote turns a yes/no reply into evidence that she can read for herself.

**What happens next.** Claude Tag searches the connected docs and posts progress in the thread under her message. The answer lands in that thread too.

**What she receives.** A Claude Tag answer found in docs or channel history always includes the source it came from. Priya can therefore read the reply, open the document that Claude read, and check any quoted passage against the plan itself.